**The `mip` label object in an Inference hooks file frame**

`"mip"` is the `type` of a Microsoft Purview Information Protection label. Such labels appear in `sensitivity_labels.labels` of a file frame, which Inference hooks send to a Claude Enterprise organization's AI security server for uploads covered by a beta file check. `label_id` is the label's GUID, in lowercase and without braces. `entra_tenant_id` is the GUID of the tenant that the label names, in the same form, or `null` when the label doesn't name exactly one tenant as a GUID.

```json
{
  "type": "mip",
  "label_id": "33333333-3333-3333-3333-333333333333",
  "entra_tenant_id": "44444444-4444-4444-4444-444444444444"
}
```